**The `uncompilable` list**

`uncompilable` is the part of a compiled ruleset, in the Claude Cookbook guide "Content policy enforcement with Claude", that surfaces clauses which did not become rules. Every entry carries `policy_ref`, `policy_text` and a `reason`. The sample compile of the synthetic ad policy (not compliance guidance) produced two entries, both from clause 1.2. The gaming-license requirement needs an external lookup, and "21+ preferred" is a stated preference rather than a requirement, so it has no violation to check.